Hannah has just taken over customer support at a property management firm. Her predecessor left no notes on which automated assistants exist in the firm's GoHighLevel location or what reference material is stored there, and she wants to see what is available.

The skill makebox-ghl-ai-agents fits her question. It is part of MakeBox for GoHighLevel, a plugin in the Claude marketplace that connects the GoHighLevel CRM (customer relationship management system) to Claude through MakeBox MCP. The skill inspects the available GoHighLevel AI agents and knowledge-base resources in an authorized location. Its described job is inspection, which matches Hannah's need to take stock. With the plugin added to Claude and the firm's location authorized, she can use makebox-ghl-ai-agents to look over both the agents and the knowledge-base resources.